**A Claude thread interrupted when a Slack channel gets shared externally**

Claude may be partway through a conversation in a Slack thread when the channel is shared with another company through Slack Connect. The session from before the sharing can't go on in that thread, so the way forward is an `@Claude` mention in a new thread. Claude Tag, Claude's Slack app, explains the situation with this notice: "This channel is now shared with another organization through Slack Connect, so this thread's earlier session can't continue here".